For years, a wine shop's yes-or-no pairing widget kept `max_tokens` tiny because the answer is a single word. Its developer is removing the prefill (a final `assistant` message that started the reply) to move to Claude Haiku 5.5, and wonders whether the small limit can stay.

It can't be sized to the visible word alone. On Claude models where thinking is always on or on by default, thinking tokens count toward `max_tokens` together with the answer. Claude Haiku 5.5 (`claude-haiku-5-5`) uses adaptive thinking, in which Claude determines when and how much to think, whenever the `thinking` parameter is omitted. On Claude Opus 5.6, Claude Sonnet 5.6 and Claude Fable 5.2, thinking is always on.

The developer sets `max_tokens` high enough for the entire response, thinking included, and reads the yes or no from the response's `text` block.